**`claude` and `claude "query"` in the Claude Code CLI**

The bare `claude` command, typed in a terminal with no arguments, starts an interactive Claude Code session. A quoted string after the command still produces an interactive session, and Claude Code treats that string as the initial prompt.

```bash
claude
claude "explain this project"
```

The first line opens a session without a starting prompt. The second opens one whose first prompt is already "explain this project".